Subtask strings in a list can say what each subagent should do, but they cannot say "loop over these, branch on the outcome, then reduce the results." When a plan needs that structure, let the model write a brief program and run it in an interpreter isolated from the host. For harnesses that grow out of the Claude API's Python orchestration mode example, whose Workflow tool takes only the flat list, this approach is known as sandboxed orchestration scripts.